**Listing all documents from an MCP server**

A client that shows autocomplete suggestions for document names needs the full list of documents from its Model Context Protocol (MCP) server. No parameter is involved, so the URI can stay fixed. With the MCP Python SDK, and with `docs` as a mapping from document IDs to contents, the code looks like this:

```python
@mcp.resource(
    "docs://documents",
    mime_type="application/json"
)
def list_docs() -> list[str]:
    return list(docs.keys())
```

Because `docs://documents` never changes, the `list_docs` function defines what MCP calls a direct resource.